**Q: My Claude computer use workflow runs a few hundred actions. If I keep only the latest screenshots and drop the rest, that should be all the context management I need, right?**

Not at that length. Keeping only recent screenshots is a rolling buffer, and Anthropic's May 2026 guide to computer and browser use names its one real limitation: anything outside the buffer is gone. The original instructions, what the agent already tried and where it is in the task all disappear with the pruned screenshots. Anthropic considers that fine for short tasks, under about 50 actions. For anything longer, it recommends combining the rolling buffer with compaction, which summarizes the conversation before discarding it.